A certification in the `/math-proof:siege` ledger has to cite a numbered entry, so that entry should exist before the proof checks come back. To arrange this, the math-proof plugin's skill has the judge write the settled [GOAL] line as soon as a round's result files hold the full written proof for the first time, in the same planning step where it composes the verify queries that will check the proof. The number is predictable: a round's new lines are counted in file order, continuing after the final entry in the run directory's ledger file, `DIR/ledger.md`.